Where are the safety evaluations for Claude Mythos 5 written up? Anthropic documents them together with those for Claude Fable 5, so a reader searching under either model name ends up at one shared document. Claude Mythos 5 is the verification-required model whose Claude API ID is `claude-mythos-5`. The shared document is the system card for Claude Fable 5 and Claude Mythos 5, hosted on Anthropic's website at https://www.anthropic.com/claude-fable-5-mythos-5-system-card.